One scope, `read:analytics`, unlocks two separate APIs for an Enterprise Admin API key. Through the Claude Enterprise Analytics API it reads engagement, adoption, cost, and usage reports. Through the Usage and Cost Analytics API it reads token usage and cost reports. A key may combine it with scopes from other APIs, for instance `read:spend_limits`.